Marta leads a platform team that reaches Anthropic's models through a cloud provider, and she is planning a move to a newer model. She wonders whether its rule about keeping data applies only to customers who call Anthropic directly, which would leave her setup untouched.

It applies to her as well. Anthropic's changelog entry of Dec 21, 2026 announced that Claude Opus 5.6 requires data retention by default, whether it is used directly from Anthropic or through a cloud provider. The model's ID is `claude-opus-5-6`. Routing requests through a cloud provider does not change the default, so Marta should treat data retention as the starting condition for Claude Opus 5.6 when she writes her migration plan.